**Q: Does `bypassPermissions` in Claude Code only cover files and shell commands? I assumed browser actions would still be checked.**

Browser actions are covered too. In `bypassPermissions` mode, which disables most permission prompts and safety checks, Claude in Chrome actions can skip both safety checks and permission prompts. Actions in the Desktop Browser pane can skip them as well, on Claude Code v2.1.345 or later.

Don't count on a prompt or a check to stop a browser action while this mode is on. Use `bypassPermissions` only in isolated environments such as containers, VMs, or dev containers without internet access, where Claude Code cannot damage your host system.